An open-source maintainer committed a settings file so that Claude Code would start without approval prompts. When he opens a cloud session on the repository, the session starts in a different mode, with no error. He rechecks the file for mistakes.

The file may be perfectly valid. Claude Code cloud sessions don't honor `defaultMode: "bypassPermissions"` or `defaultMode: "dontAsk"` from settings files. The first mode disables most prompts and safety checks, and the second denies calls that would otherwise prompt. Either value is ignored silently, and the session starts in the permission mode shown in the mode dropdown instead. As a result, a repository's checked-in settings can't start a cloud session in bypass-permissions mode. To know which mode a cloud session will start in, he should read the dropdown.